An on-call engineer at an online fitness studio is paged because class bookings have stopped syncing with Zoom. The logs show two different failures, and she needs to know where to look first for each.

The quick reference in the Zoom plugin's `build-zoom-rest-api-app` skill (anthropics/knowledge-work-plugins) covers both Zoom REST API responses.

For "401 Unauthorized", the skill names two causes: the token has expired or it has the wrong scopes, the permissions attached to the token. She should check expiry and scopes, using `concepts/authentication-flows.md`.

For "429 Too Many Requests", the skill says to check the response headers for the reset time, which tells her when the limit resets. It points to `concepts/rate-limiting-strategy.md` for this case.

The two errors need separate fixes: the 401 concerns her credentials, and the 429 concerns request volume.